A five-person consultancy has no device management system, so its founder configures Claude Desktop with a local JSON file. A friend's settings use flat names like `artifactsSlidesEnabled`, and the founder is unsure how to write them in that file.

The flat names are MDM keys, for plist or registry deployment. For non-MDM users or Bootstrap remote configuration, Claude Desktop takes a nested JSON form. The four Beta artifact keys listed in v7.37095.0 (2026-11-24) took this shape, shown with sample values:

```json
{
  "artifacts": {
    "enabled": true,
    "designSystemPlugins": ["<string>"],
    "design": {
      "enabled": false
    },
    "slides": {
      "enabled": true
    }
  }
}
```

Here `artifacts.enabled` corresponds to `artifactsEnabled` (Allow Artifacts), `artifacts.designSystemPlugins` to `artifactsDesignSystemPlugins` (Design systems), `artifacts.design.enabled` to `artifactsDesignEnabled` (Allow Design), and `artifacts.slides.enabled` to `artifactsSlidesEnabled` (Allow Slides). Design and Slides are each an object holding `enabled`, and the design systems value is an array of strings.